Lucien writes internal training notes about Claude Code, so the word "ultracode" keeps appearing in his prompts. Each time, the terminal highlights it and Claude treats it as a request for a dynamic workflow, a multi-agent script he never wanted.

For a single prompt, he can wrap the word in backticks while typing, which makes this an ordinary file search:

```text
find every file that mentions `ultracode`
```

If the word is already highlighted in the terminal, pressing Backspace right after it dismisses the keyword, and so does `Alt+W`. On macOS that shortcut is `Option+W`, with Option set as Meta. Since Lucien types the word all day, the better fix is to open `/config` and turn off **Ultracode keyword trigger**, which disables the keyword for every prompt.